**What symptoms would tell me my review prompt is too strict for Claude Opus 4.8, as opposed to the model simply looking less hard at the code?**

Compare how deeply the model investigates with how much it reports. With an over-conservative prompt (one containing lines such as "don't nitpick" or "only report high-severity issues"), Claude Opus 4.8 can do the same depth of investigation while converting fewer of those investigations into reported findings. The gap shows up especially on lower-severity bugs.

Your metrics offer a second clue. Precision, the share of reported findings that are real, typically rises. Measured recall, the share of real bugs that get reported, can fall, even though the model's underlying bug-finding ability has improved over prior models.